**How to turn on on-demand compaction for Claude Models on Google Cloud (Google managed)**

On-demand compaction lets your application ask Claude for a summary of a conversation at a time you choose, then continue from that summary. On Claude Models on Google Cloud (Google managed) it is a beta feature of the Messages API.

1. **Confirm the model.** The Google managed offering supports Claude Haiku 5.5; Claude Sonnet 4.6, 5, 5.5 and 5.6; Claude Opus 4.6, 4.7, 4.8, 5, 5.5 and 5.6; Claude Fable 5, 5.1 and 5.2; and Claude Mythos 5, 5.1 and 5.2. Claude Mythos Preview is not among them.

2. **Opt in to the beta.** A beta header is the means by which a request reaches experimental features and new model capabilities that are not yet part of the standard API. The one that on-demand compaction requires is `compact-2026-09-04`.

3. **Ask for the summary.** Send the conversation as it stands, with the same system prompt and tools you have been using, and add this field to the request:

```json
"compaction": {"type": "summarize"}
```

4. **Read the response.** It holds one `compaction` block, made up of readable summary text and a signature. No reply to the user is generated.

5. **Continue from the block.** Put the block first in `messages`, exactly as it came, drop the messages it summarizes, and add your next turn after it.

6. **Keep sending the header.** Each later request that includes the signed block still needs `compact-2026-09-04`.